**Full tool list for the Zillow plugin in Claude?**

The Claude marketplace listing for Zillow shows nine tools:

- `calculateHomeAffordability`
- `get_rent_zestimate`
- `get_zestimate`
- `get_zestimate_history`
- `get_zestimate_info`
- `interestRateMortgagePaymentSimulator`
- `zillow_city_neighborhood_real_estate_information`
- `zillow_property_details_by_address_or_name`
- `zillow_property_search`

The naming style is mixed. Two tools, `calculateHomeAffordability` and `interestRateMortgagePaymentSimulator`, use camelCase, while the other seven use underscores. Of those seven, four begin with `get_` and are named for the Zestimate, Zillow's estimate, and three begin with `zillow_` and are named for city and neighborhood information, property details and property search.